**How to set up Claude Cowork for a competitive teardown**

These steps prepare Claude Cowork to compare your product with competitors and write a feature and positioning matrix plus a gap brief.

**1. Add the Product Management plugin if you can.** It gives you a ready-made starting point. If your admin manages plugins and this one is not available yet, skip the step. A plain prompt produces the teardown without it.

**2. Connect your tools.** Claude is more powerful when it works directly with your systems. Add a connector for each tool you want Claude to use. Permissions and access stay under your control.

**3. Build a working folder.** Drag the files for the job into one folder on your machine. A folder for the second quarter might look like this:

```
Product / competitive / q2
  our-product-overview.docx
  positioning-one-pager-q1.pdf
  acme-pricing-apr.png          (optional)
  northwind-onboarding-01.png   (optional)
```

The core files are your product overview doc and last quarter's positioning one-pager. Competitor screenshots and pricing PDFs that you have already collected are optional extras.

**4. Point Claude at the folder.** Select it in Cowork's chat bar. The folder works in both directions: Claude reads your files from it and writes the matrix and the gap brief back into it.

**5. Create a project if the work repeats.** When you refresh the teardown every quarter, create a project from the working folder. Your competitor list, your instructions and memory then stay attached for the next round.